**I run a small shop and I'm brand new to all this. Did Anthropic put out any kind of class aimed at people like me?**

It did. When Anthropic launched Claude for Small Business, its Claude Cowork plugin for back-office work, it also released a course called AI Fluency for Small Businesses, created with PayPal. AI fluency means the ability to understand and use AI well. The course concentrates on the workflows, tools and broader needs of small business owners. According to Lina Ochman, Anthropic's Head of U.S. SMB, writing on September 10, 2026, it also gives tactical guidance on building discernment about AI outputs.